A publisher's chart of the most common opening requests in Cowork has an odd winner: a bracketed sentence that nobody typed. The developer built the chart by taking the first user message of each transcript from the Compliance API.

That sentence is a stand-in. For Claude Enterprise local sessions, which run on users' machines, the messages endpoint never returns the system prompt. A user-role marker message takes its place, with these fields among others:

```json
{
  "role": "user",
  "provenance": {
    "type": "synthetic_marker"
  },
  "content": [
    {
      "type": "text",
      "text": "[system prompt content not shown]",
      "truncated": true
    }
  ]
}
```

The marker normally appears once per session, and a session with no available content has none. Blindly discarding the first message is therefore unreliable. The chart code should skip records whose `provenance.type` is `synthetic_marker` and then pick the opening user message.